**Bad token or missing role? Telling the two sign-in failures apart**

A token sent to a self-hosted Claude Managed Agents server can be refused for two reasons. Its groups may match no entry in `roles`, the issuer setting that maps groups to roles. That case returns `403`, and the log line contains `token holds no role`. Alternatively, the token itself may fail one of the server's checks. The response is then `401`, and the reason is in the log line that contains `oidc token`.